Maintainers of an open-source charting library built an agent that reads new issues, which any stranger can file. To save time, they let it run shell commands and edit files in the repository without asking anyone.

That pairing is what Anthropic advises against for Claude Managed Agents (beta). Issue text written by the public is untrusted input, and the thing to review is which tools and credentials an agent holds while it reads such input. The recommendation is that no agent reading untrusted input has a tool on `always_allow` that writes files, runs commands, or changes records. `always_allow` is a value of `permission_policy`, the per-tool setting that governs approval.

The maintainers list the agent's tools and credentials, find the command and file-writing tools on `always_allow`, and either change their policy or remove them from this agent.